A junior in-house lawyer habitually puts a protective legal marking at the top of everything she drafts. She wonders whether the board approval going out to directors should carry it too.

It shouldn't, according to the `/written-consent` skill in the corporate-legal plugin of Anthropic's claude-for-legal repository. The skill treats the executed written consent as a corporate record that is not privileged, so it tells Claude not to apply the work-product header to the consent as circulated.

The drafting notes, signatory tracker and analysis are different. The skill classes them as work product, and Claude prepends the header found under `## Outputs` in `~/.claude/plugins/config/claude-for-legal/corporate-legal/CLAUDE.md`. That header differs by user role, as recorded in `## Who's using this`. The skill's templates mark the spot like this:

```
[WORK-PRODUCT HEADER — per plugin config ## Outputs — differs by role; see `## Who's using this`]
```